How many shared artifacts did a member view while Chat and Cowork unified was on? The Claude Enterprise List User Activity endpoint (`read:analytics` scope) has no number for that, because views of shared artifacts are currently not measured. Chat and Cowork unified means Cowork's features inside claude.ai chat, and its chat metrics do list a field for this: `chat_cowork_unified_metrics.chat.distinct_shared_artifacts_viewed_count`. It returns null every time, which reflects the lack of measurement.